An appliance-repair helper on the Claude API jumps straight to "replace the part" without asking what the customer already tried. The developer changed "ask questions" to "ask clarifying questions" and reran the eval, and nothing visible happened.

A change smaller than the eval's noise floor, its chance variation, is kept or reverted largely by luck, and rewording a line rarely gets past that floor. Eval hill-climbing therefore fixes the targeted behavior at its root: rewrite the section that causes it, or add the rule or capability that is missing. Here the train transcripts point at a prompt section that lists replacement parts before anything else. The developer rewrites that section around diagnosis and adds a rule to gather symptoms before recommending a part. Both edits test one hypothesis, so they ship as one patch, kept or reverted whole.